**`provider: bedrock` upstream in Claude apps gateway**

`provider: bedrock` under `upstreams` in `gateway.yaml` makes Claude apps gateway forward model requests to Amazon Bedrock. Anthropic's AWS example (working, though not a supported production deployment) writes the entry as:

```yaml
upstreams:
  - provider: bedrock
    region: <your-region>
    auth: {}
```

The empty `auth: {}` selects the AWS default credential chain, which means the task role on ECS or the IRSA role on EKS. Set `region` to the same value as `$AWS_REGION`, because the ARNs in the gateway's IAM policy need to cover it.